**Q: Once I've connected my phone to a Claude Code session with Remote Control, the work moves to Anthropic's servers, right? So I can shut down my laptop?**

No, leave it on. Remote Control lets claude.ai/code or the Claude mobile app drive a Claude Code session on your machine, but Claude goes on running locally from start to finish. Code executes on your computer, and files are accessed there too. What you see in the browser or the app is a window into that local session. Two things therefore have to hold for as long as you want to use it: the computer stays powered on, and the `claude` process stays running.